Gareth, a technical writer, likes to scroll up through his terminal's own history to reread what Claude said about a draft. With Claude Code taking over the whole window, the conversation is not in that history, and he has resorted to pasting replies into a scratch file.

What he sees is the fullscreen alternate-screen renderer, which can be switched off. Claude Code 2.1.132 (May 6, 2026) added the `CLAUDE_CODE_DISABLE_ALTERNATE_SCREEN=1` environment variable to opt out of that renderer and keep the conversation in the terminal's native scrollback. Gareth starts Claude Code like this:

```bash
CLAUDE_CODE_DISABLE_ALTERNATE_SCREEN=1 claude
```

The same release's `/tui fullscreen` banner listed lower memory usage, mouse support, and auto-copy on select as benefits of the fullscreen renderer, so he can weigh those against having native scrollback.